A junior developer learns that a reviewer found two imports missing from the generated dependency list for a port. The quickest repair looks like opening the output file and typing in the two lines.

The Claude Code Migration Kit's prompt `prompts/01-dependency-map.md` directs otherwise. Any confirmed discrepancy is a bug in the script that builds the dependency map, not in the map. Claude fixes the script so that it handles the pattern behind the miss, not just the files that happened to be caught. It then regenerates the whole map and resamples with fresh reviewers and fresh files. A review round is clean only when both skeptic reviewers come back empty in both directions, with no edges that the script missed and none that it invented. One empty report out of two doesn't meet that bar.